The Snowflake connector is one of the tool connections used in Claude Cowork's cloud cost anomaly workflow, which reports on unexpected increases in a cloud bill. With it, Claude can query the cost-and-usage tables held in the warehouse. The result is an anomaly report that runs against the same data Finance sees.